`stop_reason: requires_action` on a Claude Managed Agents session means that the session is waiting on the client. While it waits, the events it accepts are limited to settle events, those that resolve work already in progress: `user.tool_confirmation`, `user.tool_result`, `user.custom_tool_result` and `user.interrupt`. One condition widens the list. When async tools are in use, a session waiting on the client usually accepts a `user.message` in addition.